**Package registry credentials alongside MCP Registry login**

Logging in to the MCP Registry covers only the registry entry; a GitHub Actions workflow that also releases the underlying package may need a credential for that package registry too. In the example for an npm-based local server, the package is pushed to npm before the server is published to the preview MCP Registry. That step reads `NODE_AUTH_TOKEN`, whose value comes from a secret you add under the name `NPM_TOKEN`.

```yaml
env:
  NODE_AUTH_TOKEN: ${{ secrets.NPM_TOKEN }}
```